`disabledMcpjsonServers` is a Claude Code setting that rejects particular MCP (Model Context Protocol) servers defined in a project's `.mcp.json` file. Its value is an array of strings, each a server name spelled as it appears in `.mcp.json`. Once a name is listed in any settings file that a session loads, that session skips the server and doesn't ask about it. The key is accepted in user, project, local and managed settings, and it is unset by default.

```json
{
  "disabledMcpjsonServers": ["filesystem"]
}
```